Batch API use is permitted with Anthropic Human Review off, as long as the organization has no Legacy Zero Data Retention (ZDR) arrangement. Anthropic Human Review is the review of automated safety findings by Anthropic's team, and its setting has no effect on batch storage: Anthropic stores batches either way. The same holds in Claude Platform workspaces using Enterprise Frontier Safeguards, and there the organization's own team is unable to review batch requests.